Claude Models on Google Cloud (Google managed) changes two things for Messages API image code that was written against the Claude API. Images have to be sent as base64 data embedded in the request body, so any `image` block that uses a URL or a Files API `file_id` needs rewriting. Requests also have to fit a size limit that is lower than the Claude API's. Model selection is unaffected, because vision (image input) is available for all Claude models on this platform.